**Comparison: three form-related skills in WordPress Lead Generation & CRO - Automations.app**

WordPress Lead Generation & CRO - Automations.app, a Claude marketplace plugin, has six skills. Their combined scope is conversion rate optimization (CRO), Gutenberg and Elementor forms, blog lead magnets, exit-intent popups, missing form notifications, email follow-up and UTM attribution. Three of the six deal with a form and what happens after someone submits it.

| Skill | Applies to | What it does |
|---|---|---|
| wordpress-contact-quote-form-optimizer | A contact, demo or quote form | Optimizes for completion and lead quality; drafts required and optional fields, placement and consent |
| wordpress-missing-leads-troubleshooter | A contact form that says it submitted while leads or notifications are missing | Uses redacted evidence to separate acceptance, notification email and CRM routing failures |
| wordpress-lead-follow-up-builder | Inquiries, demos, quotes or downloads | Drafts confirmation, sales routing and consent-aware email sequences with defined stop rules |

The form optimizer is concerned with how the form is designed, and its placement drafts address Gutenberg, Elementor or shortcodes, three ways a form can be put on a WordPress page. Diagnosis is the troubleshooter's role: it asks whether the submission was accepted, whether the notification email failed, or whether routing into the CRM, the system that tracks customer contacts, broke down. Messages that come after a successful submission belong to the follow-up builder, whose instructions tell Claude to verify the actual platform trigger. Consent appears in two of the three descriptions, as part of the form drafts and as a property of the email sequences.